A sportswear brand's developer, signed in to claude.ai as an Owner, has permitted external prompt checking for the company and expects traffic at his review server. Nothing arrives, and the enforcement switch stays off.

Inference hooks, the Claude Enterprise feature that holds prompts and tool calls for an AI security server's allow or deny verdict, need a saved endpoint first. Until one exists, the Inference hooks settings page warns that prompts aren't being inspected yet, and **Enforce verdicts** remains off with a **Requires endpoint** badge. To save one, he does the following:

1. He clicks **Configure**, which opens the **Set up endpoint** dialog box.
2. He fills in **Endpoint URL** with the address that receives verdict requests. Only `https://` URLs are accepted.
3. He clicks **Next** to save.

Afterward, the **Configure** button reads **Edit**.